An aquarium's IT help page says "ask an admin to unblock it" for every refused address when staff store a secret for Claude. That advice fits only one of two `400` errors in the Claude Tag API (beta, Claude Enterprise organizations only). Either can concern a host in a Bundle credential's `allowed_hosts` or in `auth.token_endpoint`.

- `credential_host_not_allowed`: no credential may reach the host, for example one of Anthropic's own. Drop the host.
- `credential_host_restricted`: a domain entry of the organization, which the message calls a network rule, blocks requests to the host or holds them for approval. Drop the host if it isn't needed. Otherwise find the entry and change it, provided that lifting the block is safe wherever the entry's Bundle applies.

The help page can choose its text from `error.details.error_code`.